**Q: My understanding of riv2025-long-horizon-coding-agent-demo is that editing `claude_code.py` means rebuilding the Docker image, but I don't have to redeploy the CDK stack. Is that correct?**

Yes, that is correct. In Anthropic's archived re:Invent 2025 demo repository, these changes need an image rebuild and no CDK deploy:

- `prompts/`, including the build plan and system prompt
- `claude_code.py` and `bedrock_entrypoint.py`
- `src/*.py`, such as `git_operations` and `github_integration`
- `frontend-scaffold-template/`

The opposite holds for `infrastructure/lib/claude-code-stack.ts`, the AWS CDK stack that defines ECR, the S3 buckets, CloudFront distributions and IAM roles. A change to that file needs a CDK deploy, done with `make deploy-infra`, and no image rebuild.